ES256 and RS256 are the two algorithms Anthropic can use to sign the ID token issued after a sign-in with Claude, a feature in beta. The signature exists so the receiving app can confirm that the token is real. Every ID token is signed. An app gets ES256 signatures from the start and keeps getting them until someone switches that app to RS256 in the Claude Console.